A software company's employment counsel has years of memos on dismissals, all laid out the same way, and she wants new drafts to look like the ones her colleagues already read.

The termination-review skill of the employment-legal plugin, in Anthropic's anthropics/claude-for-legal repository, handles layout in two ways. First, it tells Claude to prepend the work-product header found in the `## Outputs` section of `~/.claude/plugins/config/claude-for-legal/employment-legal/CLAUDE.md`. That header differs by user role, as set out under `## Who's using this`, and it always comes first in the output.

Second, Claude is told to match the memo format of the seed termination memos referenced in that configuration, where one exists. The plugin's first-run interview, `/employment-legal:cold-start-interview`, reads three recent termination memos.